The starting policy doc is what claude-tag-oncall setup offers a team that has nothing written down yet. In this oncall plugin for @Claude in Slack, the doc covers severity levels in the team's own words, how incidents are declared, deploy windows, escalation preference and cadences. It is drafted from a bundled template into the team's own doc store, and every default is marked "(proposed)" for the team to edit. Once the team accepts it, it becomes authoritative through the same import that setup uses for existing runbook instructions.